# How to Authenticate, Then Create and List Federation Issuers on the Claude Platform

These steps apply to the federation issuer endpoints of the Claude platform's beta organization API.

**Step 1: Set aside the Admin API key.** The federation issuer endpoints do not accept Admin API keys. Create, List, Get, Update and Archive each require an OAuth access token, and that token must have the `org:admin` scope.

**Step 2: Obtain the token.** Two routes lead to a suitable token. You can run the following command, which requests the scope by name:

```
ant auth login --scope org:admin
```

Alternatively, the token can come from a workload identity federation (WIF) rule. Anthropic's guide "Manage WIF with the Admin API" is the related reading.

**Step 3: See which issuers exist.** The List Federation Issuers operation is a GET request to the collection path:

```
GET /v1/organizations/federation_issuers
```

**Step 4: Create an issuer.** Create Federation Issuer keeps the path from step 3 and changes the method to POST:

```
POST /v1/organizations/federation_issuers
```

Neither of these two requests has an issuer ID in its path, and the HTTP method alone decides whether the call lists issuers or creates one. The same kind of credential serves both steps, because the `org:admin` OAuth requirement is identical for the GET and the POST.